**Q: The Claude for Manufacturing clock check found our two systems a few minutes apart. That's just noise we can ignore, isn't it?**

Not if it exceeds the systems' own recording granularity. The offset self-check in the plugin's onboarding skill compares the timestamps that two systems hold for one event, and `time-config.md` reads a skew of minutes rather than hours as genuine clock drift on a machine or server. It calls this a real finding, and the prescribed action is to report it to the plant's IT. This differs from a whole-hour offset, which the file attributes to timezone declarations or daylight saving handling.